A SHA-256 hash of a CA certificate's DER encoding, expressed in lowercase hexadecimal, is reported for a certificate attached to a tunnel. The hash covers the DER form, even though the certificate is submitted as PEM text. In the Tunnels API of the Claude API, which is in research preview, this value is the `fingerprint` field of the `BetaTunnelCertificate` object.